**The layers of the Zoom Video SDK Flutter wrapper**

The Zoom plugin is a partner-built Claude plugin for planning, building and debugging Zoom integrations, and it is published in Anthropic's knowledge-work-plugins GitHub repository. Its video-sdk skill includes a page titled "SDK Architecture Pattern", which describes how the Flutter wrapper for the Zoom Video SDK is organized. According to that page, the wrapper exposes two kinds of things to an app: helper-centric APIs and event constants.

The skill divides the wrapper into four layers.

The first is the core platform wrapper, which consists of `ZoomVideoSdk` and the platform channel.

Next comes the session object, which the skill groups with the models for user state and session state.

The third layer holds the domain helpers. Eight domains are listed: audio, video, chat, share, recording, live transcription, phone and subsession.

The fourth layer is the event channel. It works through `ZoomVideoSdkEventListener` and the `EventType` constants.

The last two layers correspond to the two parts of the page's opening description. The helpers for audio, chat, recording and the other domains are what the phrase "helper-centric" points to, and the `EventType` constants in the event channel are the event constants. Three identifiers are named across the four layers: `ZoomVideoSdk` belongs to the core platform wrapper, while `ZoomVideoSdkEventListener` and `EventType` both belong to the event channel.